**Checking how a file is shared**

Suppose a user of Claude Desktop wants to know who can open a file through a sharing link, what each link permits, and when it runs out. The local Microsoft 365 connector answers those questions without handing over the link itself, because the address is never part of the result. The read tool that produces this list of a file's sharing links is `sharepoint_list_sharing_links`.